**Q: My understanding is that Base44 wanted to go beyond just generating apps. Correct? And where do Superagents fit?**

That's correct as of July 2026. Anthropic's customer story from that month said the Base44 team aimed to turn the vibe-coding platform from a tool that builds apps into one that also helps people manage and grow what they've built. Base44 Superagents, which were public by then, run workflows around those apps. The story tied these goals to model progress, saying that the team's goals for the platform advance as Claude model capabilities do. It also said Claude Fable 5 gave Base44's product, engineering, and design teams confidence to build more ambitious parts of the Superagents platform.